Being served by Anthropic-managed git doesn't guarantee that a session in a Claude Code self-hosted environment (public beta, Team and Enterprise plans) gets git access. Organization policy might deny it, or the session might lack authorization for the repository, among other possible causes. To find out which applies on a runner started with `--use-anthropic-git-proxy`, search its log for a line containing `remote: access denied by the git proxy` and read the explanation that follows on the same line.